Deleting is what removes a session transcript here, because sessions are stateful resources whose transcripts otherwise persist. The feature concerned also falls outside zero data retention (ZDR) eligibility, unless it is self-hosted under Legacy ZDR. These retention terms describe Claude Managed Agents, a beta identified by the header `managed-agents-2026-04-01` and offered on Claude Models on Google Cloud (Anthropic managed), Claude Platform on AWS and the Claude API.